An IT administrator at a water utility is building next year's maintenance calendar. Her security team uses Claude through Claude Console for incident response with adjusted safeguards, everything works today, and she asks whether any deadline could interrupt it.

One date belongs on the calendar: February 28, 2027. Participants in Anthropic's Cyber Verification Program (CVP) who hold Defense Access, the tier for defensive work such as security operations and incident response, must meet the updated security requirements in Claude Console by then. Anthropic is giving advance notice of the date.

If the requirements aren't met in time, CVP access turns off and stays off until they are met. One change she can plan for concerns API keys: until that date Defense Access allows only keys that expire within seven days, and afterward it doesn't allow API keys.